**`enabled: false` for computer tools a driver doesn't override**

`enabled: false` is what the Anthropic TypeScript SDK sends to the API for any computer toolset tool that your `BetaAbstractComputerToolset20260801` subclass (beta) leaves without an override. The same happens to a tool written as an arrow-function field: TypeScript compiles it, but the SDK does not detect it. Write every tool as a method.

```ts
protected override async screenshot() {
  return { data: await this.backend.pngBase64() };
}
```